**Q: I manage a verification group and haven't written RTL in years. I assume Anthropic's "Claude Code for Semiconductor Teams" webinar is only for hands-on chip designers, right?**

No, the intended audience is wider than that. Anthropic says the "Claude Code for Semiconductor Teams" session was built specifically for semiconductor engineers and leadership alike. Its description names four kinds of attendees: people in design, people in verification, people in physical implementation, and people driving AI innovation across their organization. A verification manager fits on two counts, since verification is one of the named areas and leadership is named alongside engineers. The session comes from Anthropic's Applied AI team, takes the form of an open AMA (ask-me-anything), and is available on demand.